A high school algebra teacher uploaded a lesson, asked for three levels, and said nothing about who is in his class. Claude never asked. What did it assume?

Anthropic's k12-lesson-differentiation skill (anthropics/k12-teacher-skills repository) makes Claude disclose this on the first output turn. If Claude never asked about specific learner needs, known as the R8 question after the skill's scope and defaults rule, it states in chat that UDL defaults were applied and invites specifics. The skill's sample wording describes those defaults as "sentence stems and a vocabulary glossary on all three tier sheets" and asks about multilingual learners or students with IEPs or 504 plans. Claude skips the statement only when the teacher already gave learner information. In that case it reflects the information back, as in "the Below sheet builds in the sentence frames for your newcomer ELLs".